**I'm just a regular member, not an admin. Where can I check how much I've been using Claude at work?**

That depends on your seat. If your company is on a Claude Enterprise plan and you hold a usage-based seat, open Settings > Usage in Claude on the web or in Claude Desktop. The page is limited to your personal usage, so you won't find any colleagues' numbers on it.

Not everyone gets this view. Seat-based users are shown a different Settings > Usage page, and so are users whose organizations have FERPA or HIPAA protections. If your page doesn't look like the usage view a friend at another company describes, one of those cases may be the reason.